No extra key is needed when a tool that already reads organization names, types, roles, groups and effective settings from the Compliance API also has to list a Claude Enterprise organization's plugins. While the Compliance API is on, its Compliance Access Key can call any `GET` endpoint of the Plugins API. The key cannot validate a marketplace or write anything there. The scope that provides both the metadata access and the plugin reads is `read:compliance_org_data`.